**Travelers' Claude rollout, January 2026 onward**

Travelers gave Claude assistants to nearly 10,000 people in January 2026, according to Anthropic's case study of the company. That first group consisted of engineers, data scientists, analysts and product owners. Access has since expanded, and the case study, titled "Deepening risk expertise through AI," puts the later total at nearly 25,000 employees.